Anthropic's StubHub case study explains why support for a ticket marketplace differs from support in traditional e-commerce: ticketing runs on unforgiving deadlines. Customers who contact StubHub are often just hours or minutes away from their event, so a delayed response could mean a missed concert. StubHub needed to reduce response times dramatically while keeping service quality high on issues such as order tracking, ticket access and last-minute policy questions. The case study says traditional support models couldn't meet these demands.